`io.modelcontextprotocol/events` is the identifier of Events, the Model Context Protocol (MCP) extension that lets a client subscribe to upstream happenings such as a GitHub push. SEP-3415 (created 2026-10-05, status Final) specifies that it is declared through Extension Negotiation. The identifier goes in as a key inside the `extensions` field of capabilities, and the value under that key is the extension's settings object:

```jsonc
"extensions": {
  "io.modelcontextprotocol/events": {}
}
```

The extension is defined for protocol revision `2026-07-28` and later.